**Checking a Claude Code plugin's manifest and frontmatter from the shell**

To learn whether a Claude Code plugin's `plugin.json` manifest is sound, and whether the frontmatter in all of its skill, agent, and command files is too, run a check from your shell. Success is reported as `Validation passed` with exit code `0`. If you want warnings to fail the check too, add `--strict`. The command is `claude plugin validate`, followed by the plugin's path:

```bash
claude plugin validate ./my-first-plugin --strict
```